**The `diagnostics` response field**

`diagnostics` is a field of the `Message` object that the Claude Messages API (`POST /v1/messages`) returns. It holds request-level diagnostics as a `Diagnostics` object, or it is `null`. The null value has two causes. Either the request did not supply `diagnostics`, or the request supplied it and no prompt-cache divergence was detected.